**Q: We exchange EDI documents with trading partners. My understanding is that the Celigo plugin for Claude deals with both X12 and EDIFACT. Is that right?**

Yes, both are named. The Celigo plugin in the Claude marketplace includes a skill called `building-b2b`, which is for building Celigo B2B Manager EDI integrations, and its coverage includes X12/EDIFACT flow patterns. The same skill also covers trading partner onboarding, EDI profiles, file definitions, and transaction monitoring. Onboarding partners is one of the situations in which the listing says to use `building-b2b`.